**Handoff note: the ticket-routing pod now uses an Idira SWA token provider**

*What changed.* This Kubernetes workload reaches the Claude API through Workload Identity Federation, trading the JWT-SVID from Idira Secure Workload Access (SWA), a short-lived token with its SPIFFE ID, for an Anthropic access token. It used to read that token from a spiffe-helper file. It now gives the Anthropic SDK a token provider, a function that fetches the JWT-SVID from the SWA Agent and holds it in memory.

*What was done, in order.*

1. Socket: the application container mounts `/tmp/swa-agent/public` at that same path with a `hostPath` volume and runs with:

   ```bash
   export SPIFFE_ENDPOINT_SOCKET="unix:///tmp/swa-agent/public/api.sock"
   ```

2. IDs: `ANTHROPIC_FEDERATION_RULE_ID`, `ANTHROPIC_ORGANIZATION_ID`, `ANTHROPIC_SERVICE_ACCOUNT_ID`, and `ANTHROPIC_WORKSPACE_ID` are set on the workload.
3. Call: a request sent from the pod with the provider got a reply from Claude, which is the sign of success for this setup.

*What to watch.* Keep the set of processes that can reach the socket small. Any of them that can fetch this workload's JWT-SVID can call the Claude API as this workload.

*For whoever migrates the next service.* Check the language first, since a provider needs a third-party SPIFFE library and isn't available in every language. Also compare identities before cutting over: the federation rule must match the workload's own SPIFFE ID, which can be different from spiffe-helper's, so the rule may have to be edited as part of the move.